**Admin API path for changing a customer-owned bucket**

The Admin API handles a bucket change in Enterprise Frontier Safeguards (EFS, beta) through three actions. You register the new bucket, you activate it, and you send the attach request carrying the new bucket's ID for every workspace that uses the old Amazon S3 bucket. The attach request takes the place of selecting the bucket in the Claude Console. On Claude Platform on AWS, ask your Anthropic account team before changing buckets.